An unknown certificate or token, in the check of a Claude Enterprise MCP tunnel, is one that no cluster or host uses and no Owner recognizes. The Owner revokes it, with one exception: when the allowance for an unrecorded certificate authority (CA) applies, because a running proxy might still serve a CA with no fingerprint on record, no certificate is revoked. Whether or not the revocation happens, the team follows the response to a compromised MCP tunnel.